The test for clearing the quality bar is written, with the bar's number, as the second decision rule of a measured latency search, which weighs many latency changes to a Claude API workload on an eval. The bar is the one the user chose, or else the default. An example test asks that the lower end of the interval over tasks be at or above the bar. The bar decides what is kept and never decides what is tested.